While cleaning up old records, Tunde Rossi finds a reference to a project label category that a colleague retired in claude.ai months ago. He assumes a lookup will fail because the category is no longer active, so he starts digging through old spreadsheets to find its name.

He can skip the spreadsheets. Get Project Tag Key in the Claude API, `GET /v1/organizations/apps/project_tag_keys/{project_tag_key_id}`, retrieves a tag key regardless of whether it has been archived. An archived key comes back just as an active one does, and the response object includes an `archived_at` field alongside `key` and `created_at`.

The request needs an organization-level Admin API key carrying the `read:project_tags` scope, plus the header `anthropic-beta: ce-project-tags-2026-10-09`. The project tags Admin API is a beta for eligible Claude Enterprise organizations.